`data.type` in a Claude Managed Agents webhook payload takes the form `resource.event`. Eight prefixes are in use: `session`, `vault`, `vault_credential`, `agent`, `deployment`, `deployment_run`, `environment` and `memory_store`. Their event sets differ. Six of them (`vault`, `vault_credential`, `agent`, `deployment`, `environment` and `memory_store`) each offer `.created`, `.archived` and `.deleted`. The `session` prefix has `session.deleted` plus status, thread, budget, evaluation and update events, and `deployment_run` has `.started`, `.succeeded` and `.failed`.